Three people from a prospective customer have accepted a demo invitation from Owen, a solutions consultant. He doesn't know which of them has a say in the purchase or what each one cares about right now.

When Owen asks Claude to prep him, the call-prep skill in the Common Room plugin researches every external attendee, meaning each person from outside his own company, by following the plugin's contact-research skill. For each one, Claude focuses on four things: the person's role and influence in the buying process, their own activity, recent signals of their current priorities, and their Spark persona if one is available. Spark is one of the research sources the plugin draws on from Common Room. The results appear in the Attendee Profiles part of Owen's briefing, with 3–4 bullets per person.